**Q: I'm about to start a long migration in Claude Code, and my lead keeps asking how it's going. Can she watch without looking over my shoulder at the terminal?**

She can. Have Claude Code publish an artifact, which is a live, interactive page on claude.ai, and ask it to keep that page current while the task runs. Anyone with the link can then follow progress without reading terminal output. A prompt like this one works:

```text
Turn this migration plan into a checklist artifact. Check items off as you complete them and add a note for anything you skip.
```

The page updates in place as the session continues. It stays private to you until you share it, so share it from the page header to let her see it.